A message thread locks three parts of a request in the Claude SDK's beta tool runner: the system prompt, the tools, and the fixed parameters. None of them can be edited on a thread. Because the runner uses a thread by default where threads are available, a runner can be subject to this limit without your having asked for one, and an edit to what it already sent can fail. Creating the runner without a thread lifts the limit.